**Q: Agent asked for my custom tool ten minutes ago. Status still `running`, no idle event, nothing moves. Claude Managed Agents, async tools enabled. Bug?**

Probably not: the call is waiting on your client, and your client is waiting for a signal that isn't guaranteed. Async tools let the agent carry on while calls are open, and the session keeps the `running` status for as long as any other work can proceed. As a result, neither the `session.status_idle` event nor the `session.status_idled` webhook is certain to arrive for a call that needs your answer. Treat the tool-use event itself as the trigger. When `agent.custom_tool_use` or another tool-use event that waits on you shows up, act on it then. Results and confirmations are accepted while the session is `running`.